**Telling Claude about a function it may call**

A backend engineer at a dog-grooming chain has a Python function that sends appointment texts. She has been explaining it to Claude in a paragraph of the prompt and parsing whatever comes back with regular expressions.

The Claude API has a structured place for this: the `tools` list passed to `client.messages.create`. Each tool definition is an object with three fields. `name` identifies the tool, `description` says what it does, and `input_schema` lays out the inputs, their types, and which are required.

```python
tools = [
    {
        "name": "send_text_to_user",
        "description": "Sends a text message to a user",
        "input_schema": {
            "type": "object",
            "properties": {
                "text": {
                    "type": "string",
                    "description": "The piece of text to be sent to the user via text message",
                },
            },
            "required": ["text"],
        },
    },
]
```

When Claude calls the tool, the response holds a `tool_use` block with the tool's `name` and an `input` dictionary, so her code reads the `text` value directly.